# Timeline of a first Binder Gauntlet campaign

Binder Gauntlet is a Claude Code skill, published in Anthropic's `anthropics/life-sciences` repository, for designing de novo miniprotein binders. The durations below are its guide's estimates.

**Before any work starts.** Access has to be in place: the organisation approved under the program, the user a member of the group holding the grant, the program's model visible in the model selector, and the work covered by the declared use case.

**Half a day to a day, once.** A compute administrator installs the design and prediction tools.

**Session setup.** In Claude Code, `/status` confirms the organisation and `/model <id>` selects the program's model. The skill is installed with two commands:

```
/plugin marketplace add anthropics/life-sciences
/plugin install binder-gauntlet@life-sciences
```

The user asks "which skills do you have?" to see that `binder-gauntlet` is listed. With the repository cloned to `~/life-sciences`, the self-test is run a single time:

```bash
python3 ~/life-sciences/binder-gauntlet/scripts/sequence_profile.py --self-test
```

**About an hour of session time.** This is the first run on the public sample target using one local GPU. On a cluster it is nearer two hours, since each step waits to schedule. The controls and the held-out check fall inside that time and take about one GPU-hour in total.

**Two to three hours.** The user does their own reading, scoring and hand checks.

**A working day, plus a day.** A serious run on the user's own target takes a working day of session time, followed by a day of review.